# Code review: a `PermissionRequest` logging hook for Claude Code

The submitted Python command hook reads Claude Code's event JSON from stdin. Its stated purpose is to "log every tool call and the options the user sees."

```python
import json, sys

event = json.load(sys.stdin)
with open("tool-log.txt", "a") as log:
    log.write(f"{event['tool_use_id']} {event['tool_name']}\n")
    for s in event["permission_suggestions"]:
        log.write(f"  user sees: {s['type']}\n")
```

**1. The event doesn't cover every call.** `PermissionRequest` runs only when Claude Code is about to ask for permission, or would auto-deny a call that can't prompt. `PreToolUse` runs before each call whether or not permission is needed, so it suits a full log. Both skip `EndConversation`.

**2. `tool_use_id` is absent.** This event supplies `tool_name` and `tool_input` as `PreToolUse` does, but not `tool_use_id`, so the lookup raises an error. Fields such as `session_id`, `transcript_path`, `cwd`, `permission_mode` and `hook_event_name` are present, plus an `mcp_server` object for MCP tools.

**3. `permission_suggestions` is optional.** Use `event.get("permission_suggestions", [])`. The array lists permission updates that Claude Code suggests, such as a new allow rule or a mode change. For a Bash call, an entry can look like this:

```json
{
  "type": "addRules",
  "rules": [{ "toolName": "Bash", "ruleContent": "rm -rf node_modules" }],
  "behavior": "allow",
  "destination": "localSettings"
}
```

**4. "User sees" is inaccurate.** Each dialog assembles its own options. The file-edit dialog ignores the array and works from the request itself. A dialog that reads the array may hide a suggested option, as when `allowManagedPermissionRulesOnly` removes rule-saving choices. It may also add options without an entry, such as **Yes, and switch to auto mode**, which changes the mode directly. Relabel the line "suggested."